# What an MCP server sends back for `completion/complete`

In the Model Context Protocol (MCP), a client sends a `completion/complete` request to ask a server for completion options, such as possible values for an argument that is only partly typed. The server's answer has the type `CompleteResult`. The 2026-07-28 schema defines it this way:

```typescript
interface CompleteResult {
  _meta?: ResultMetaObject;
  resultType: string;
  completion: { values: string[]; total?: number; hasMore?: boolean };
  [key: string]: unknown;
}
```

Two members are mandatory: the `resultType` string and the `completion` object. The `_meta` member, a `ResultMetaObject`, may be left out. The last line of the interface is an index signature, which means that the result is allowed to carry additional keys.

The suggestions themselves live in `completion.values`, an array of strings and the only required member of `completion`. That array has a ceiling of 100 items, and a server must not exceed it.

Because one response may hold only part of what the server could offer, two optional members describe the remainder. The number in `completion.total` counts all completion options that are available, so it can be larger than the length of `values`. A server that has 250 matches could send 100 strings and report a `total` of 250.

The boolean `completion.hasMore` answers a narrower question: do options exist beyond the ones in this response? It can be used even when the exact total is unknown. A server that knows it stopped early, but never counted the matches, can set `hasMore` to `true` and omit `total`.